`terraform init`, `terraform plan`, and `terraform apply` deploy a configuration for the Anthropic Terraform provider (beta) once you have signed in. The `init` command installs the provider from the Terraform Registry. A fourth command verifies the result:

```bash
terraform init
terraform plan
terraform apply
terraform plan
```

The last plan should report `No changes`. A proposed change that you didn't make counts as a bug, and it should be reported in the GitHub issues of `anthropics/terraform-provider-anthropic`.